A Claude Code skill with side effects, such as one that deploys or sends something, is meant to be invocable by the user alone, which `disable-model-invocation: true` achieves. A skill holding background knowledge is meant for Claude alone, which `user-invocable: false` achieves. General-purpose skills keep the default, under which user and Claude can both invoke them. This invocation control is laid out in the claude-automation-recommender skills reference of the claude-code-setup plugin.